**Which exception means "timed out" in the Anthropic Python SDK? And why did it show up much later than the timeout I configured?**

The class is `APITimeoutError`, a subclass of `APIConnectionError`. The likely reason for the delay is retrying: requests that time out are retried twice by default, so there can be three attempts in all.

This matters most for non-streaming calls. When the expected latency of such a request is longer than the timeout, the client ends the connection and retries without having received a response. To see a timeout after a single attempt, turn retries off:

```python
from anthropic import Anthropic

client = Anthropic(timeout=20.0, max_retries=0)
```

If the request really needs more time, raise `timeout` or consider the streaming Messages API.